**`base_url` in the Anthropic Python SDK**

`base_url` is the Anthropic Python SDK (anthropic-sdk-python) client setting for the root address that requests are sent to. Two early releases widened how it could be supplied. Version 0.5.0 (2023-10-18) let it accept instances of `httpx.URL`, the URL type of the httpx HTTP library. Version 0.7.0 (2023-11-15) added support for reading the base URL from an environment variable.